The `broker` sign-in flow for in-app Workforce Identity or Entra ID sign-in changes what Claude Code's `/status` shows, as long as the Enterprise Admin Console administrator hasn't allowed browser sign-in in place of the broker. In that state, `/status` has no **Google Cloud sign-in** row and no **Microsoft Foundry sign-in** row, and the developer's own credentials sign model requests. The **Managed settings (remote)** row carries this hint:

```
your admin can allow browser sign-in on the admin console's Claude Code page
```